**The `created_by_me` response field**

`created_by_me` is a boolean on each item in the response of List Memory Stores (Amazon Bedrock), a beta Claude API endpoint. It is true when the caller that made the list request created that memory store, and false otherwise. The value is therefore relative to whoever sent the request. A query parameter with the same name filters the list, while this field reports on a single store.

```json
"created_by_me": true
```